An executive assistant preparing a quarterly Zoom briefing gives a developer three requests: links to invite guests, a SIP address with its passcode, and the event's tracking sources. The Zoom Meetings API has one webinar endpoint for each, as listed in the Zoom plugin's reference in Anthropic's knowledge-work-plugins repository:

```
POST /webinars/{webinarId}/invite_links       webinarInviteLinksCreate
POST /webinars/{webinarId}/sip_dialing        getWebinarSipDialingWithPasscode
GET  /webinars/{webinarId}/tracking_sources   getTrackingSources
```

The first creates the webinar's invite links. The second gets a webinar SIP URI with passcode, and the developer should send it as POST even though its operation ID begins with `get`. The third gets the webinar's tracking sources and is the only GET of the three. Each path is added to `https://api.zoom.us/v2` with the briefing's `webinarId` filled in.